Dario manages a procurement team that is already working at full stretch. His director has picked an AI trial and suggested that two analysts "fit it in around their normal work", with nobody in particular in charge. Dario doubts the arrangement and wants something to point to.

Anthropic's Enterprise AI Transformation Guide advises against exactly this setup. Once an organization has aligned on its chosen pilot, the guide says, it should structure the pilot team with clear roles and dedicated time commitments rather than treating AI as an additional responsibility for already-stretched resources. For Dario, that translates into two requests: each person on the pilot gets a defined role, such as pilot lead or business user, and each has time set aside for the pilot instead of adding it on top of a full workload.